Budget season has arrived, and the finance lead at a small software firm asks the head of security a direct question: now that the developers use an AI coding tool that spots flaws, can the firm cancel the scanning products it already pays for? Anthropic's own recommendation points the other way. In its guide "Scaling agentic coding across your organization," Anthropic says that Claude Code can help write more secure code, but it recommends using Claude Code alongside a team's existing security tools rather than replacing them. The head of security can therefore answer that, by Anthropic's advice, the current tools stay in place and Claude Code is added next to them as a further help in producing more secure code.